Hannah, an IT administrator at a retailer, wanted Claude active only in chosen places. She turned off **Respond in all channels** on the organization's **Slack** page and turned on the enable switch for one planning channel. That channel is shared between the Stores and Finance workspaces in the retailer's Slack Enterprise Grid, and both are connected to the same Claude organization. A buyer mentions `@Claude` and is told Claude is off.

Claude Tag can behave this way in a channel shared across Grid workspaces. With **Respond in all channels** off, a mention can get a notice saying Claude is off instead of a reply, even where the workspace's or channel's own enable switch is on.

Claude replies in such a channel when **Respond in all channels** is on, using only the **Slack** page's access and settings. There is no per-channel override for Hannah to set.